**Which key does the course-progress script need?**

Tomasz, an IT administrator at a Claude Enterprise organization, is writing a nightly job that pulls staff course progress into a dashboard. The company vault holds several keys, and he is unsure which one the job should use.

For the Claude API's List Academy Enrollments endpoint, the accepted credential is an Admin API key carrying the `read:academy` scope. Both parts matter: the key must be an Admin API key, and that scope must be on it. Tomasz stores such a key in an environment variable and sends it as a bearer token:

```bash
curl https://api.anthropic.com/v1/organizations/academy/enrollments \
    -H 'anthropic-version: 2026-10-21' \
    -H "Authorization: Bearer $ANTHROPIC_API_KEY"
```

The endpoint lists members' progress in Claude Academy courses. It serves Claude Enterprise organizations only, and it excludes Claude Platform (Claude Console) organizations and organizations with HIPAA readiness enabled.